**Q: That animated demo at the top of the `ant` README is neat. How was it made, and how would I refresh it if the examples change?**

The demo GIF in the README of anthropics/anthropic-cli is recorded with a tool called VHS, found at github.com/charmbracelet/vhs. The recording is made from a file in the repository, `.github/demo.tape`, which the CONTRIBUTING.md file calls the tape. After you change the tape or the examples it shows, re-record the GIF with:

```sh
$ ./scripts/record-demo
```

Either kind of change, to the tape or to its examples, is the cue to run that script for the `ant` Claude Platform CLI demo.